**Q: We built a contract-drafting tool on Claude. One large customer wants the Claude usage charged to them instead of to us. Possible?**

Yes, through Linked billing. With that feature, your customers pay for the Claude usage that happens in your product through their own Claude organization. Once a customer has linked their organization to your app, Anthropic can bill that organization for the requests your back end makes on the customer's behalf. The customer's organization has to be one that pays Anthropic directly.

Linked billing is powered by Claude Platform OAuth, a Beta Service. Expect that endpoints, parameters, and behavior may change during the beta, and note that it might not be suitable for production use.